**Which kinds of clients should worry about timeouts with Claude Opus 5.6? Mine streams summaries and also uses compaction.**

Yours is one of them. Plan to show progress and avoid timeouts if any of three things is true: you stream summaries, you use LiteLLM, or your client waits for text. This step is for Messages API migrations from Claude Opus 5.5, 5, 4.8, 4.7, 4.6, 4.5, 4.1, Claude Sonnet 5.5, or Claude Sonnet 5.

Compaction brings a separate task: leave room for long summaries. That one isn't tied to a starting model, so everyone who uses compaction and moves to Claude Opus 5.6 should do it.